**We're porting a Python service to Java and PHP. It runs Claude Managed Agents sessions with authenticated MCP tools. What is the vault parameter called in each SDK?**

The casing differs by language. A vault holds stored OAuth credentials, and a session in Claude Managed Agents (beta) references it at creation when the agent's MCP tools require authentication. Python spells the parameter `vault_ids` and passes a list:

```python
vault_session = client.beta.sessions.create(
    agent=agent.id,
    environment_id=environment.id,
    vault_ids=[vault.id],
)
```

For your port, Java uses `vaultIds` and PHP uses `vaultIDs`, with a capital D. Should you add more languages, C# uses `VaultIds` and Go uses `VaultIDs`. In every SDK the value goes in the request that creates the session.